**Worked example: measuring two variants of a bracket**

Suppose an engineer uses `design-space-explore`, the skill in the Claude for Manufacturing plugin that makes variants of an existing model, to compare two parameter sets on a bracket in Fusion. The plugin's CAD adapter reference governs each stage.

The bracket must first be open in Fusion as the active document, as no file-only path exists. That condition is one of the behaviors the reference lists from the live connector, `fusion_mcp_read` and `fusion_mcp_execute` with the script feature type. It says to read the list before the first call, because every entry has caused a wrong answer or a lost call.

Next comes the parametric check. The connector has no read command for parameters, so a script marked `readOnly: true` reads `userParameters` and what drives each feature. That flag is enforced server-side, and the reference asks for it on all inspection calls.

The first parameter set is applied to a variant document, never the base. Another `readOnly: true` script examines each timeline item's `healthState`. Every item is healthy, so mass, volume and bounding box are read from the body's `physicalProperties`, again by script.

With the second set, one timeline item is not healthy. Under the reference's rule this is a failed variant: it is recorded as failed, and it is never measured.

The variant manifest then carries `cad_backend` with the value `fusion`; hand-authored output would carry `none`. The reference gives two reasons for the field. A record without a backend looks the same as one nobody thought to check, and when a second CAD connector appears, existing records must already hold the field used to filter them.